The value `max_tokens: 0` is what a Claude API request now sets to pre-warm the prompt cache, that is, to write the cached prefix before real traffic arrives. It supersedes the earlier `max_tokens: 1` trick. The response has empty content and bills zero output tokens, although the normal cache-write charge still applies. In Python:

```python
client.messages.create(
    model="claude-opus-5-6",
    max_tokens=0,
    system=[{
        "type": "text",
        "text": SYSTEM_PROMPT,
        "cache_control": {"type": "ephemeral"},
    }],
    messages=[{"role": "user", "content": "warmup"}],
)
```

Real traffic that uses adaptive thinking needs its `thinking` and `effort` values added to this call.